A spreadsheet add-in on Claude Opus 5 turns up the model's effort only when a user asks for a tricky formula, using per-message effort, where a message in the conversation sets the level. The developer retries declined requests on Claude Opus 4.8 and isn't sure what to do with that message.

Claude Opus 4.8 lacks per-message effort, and the right handling depends on whether the retry redeems fallback credit with a credit token:

1. With no token, leave the effort message out of the retry.
2. With a token, leave the message in.
3. If the retry returns a 400 error for that message, remove both the message and the token, then resend.

The second step is specific to Claude Opus 4.8. A retry on Claude Sonnet 5, which also lacks per-message effort, leaves out both the message and the token.